Additional notes about the Claude Code Dev Container Feature in anthropics/devcontainer-features belong in a file named `NOTES.md`. The feature's README is auto-generated from `devcontainer-feature.json`, which sits in the `src/claude-code` directory, and the README itself directs further notes to `NOTES.md`. The generated file that carries this direction is `src/claude-code/README.md`, the documentation for the `claude-code` feature.